The `build-mcp-server` skill's auth reference, in Anthropic's mcp-server-dev plugin, says that several MCP-focused hosting providers have built-in support for DCR (Dynamic Client Registration) and CIMD (Client ID Metadata Document). Such a provider handles the OAuth plumbing and runs the authorization server, leaving the developer to implement tool logic. The reference calls this usually the fastest path to a working OAuth-protected server when the user has no strong hosting preferences, and it says to check the providers' docs for current capabilities.